**Files Claude creates in the new Claude experience**

Files that Claude creates appear alongside the conversation in the new Claude experience, which merges Claude Cowork and chat. These can be documents, spreadsheets with working formulas, or presentations that open in PowerPoint, and they can be downloaded or refined further with Claude. The new experience is rolling out in stages on Pro, Max, and Ultra plans across web, desktop, and mobile. On Team and Enterprise plans it is available where Chat and Cowork unified is turned on.